`voyage-law-2` has tighter limits than most Voyage AI by MongoDB text embedding models. Its context length is 16,000 tokens, half the 32,000 of the company's other text embedding models, and its only output size is 1024 dimensions. The model is listed under the previous generation and is optimized for legal retrieval and retrieval-augmented generation (RAG). It is a third-party choice for Claude applications, since Anthropic does not offer an embedding model.